**Q: Once Claude Code drops to a backup model from my list, am I stuck on it for the rest of the session? And how long can the list be?**

You aren't stuck. A fallback chain is the ordered list of models Claude Code tries when the primary model fails, set with the `--fallback-model` flag or the `fallbackModel` setting. Claude Code works through it in the order you wrote it, and the fallback serves only the current turn. On your next message, the primary model gets the first attempt again.

The chain holds at most three models. Duplicates are removed before that limit is applied, and any entries beyond the third are ignored.